**Q: Our trial of mention-only replies is over. How do I put the Slack channel back to how Claude Tag behaved originally?**

Store the `automatic` mode explicitly with Update Slack Channel:

```json
{"settings": {"reply_mode": {"type": "automatic"}}}
```

Under `automatic`, Claude reads the channel and replies when it can help, which is its default behavior. There is no way to erase a stored reply mode in the Claude Tag API (beta, Claude Enterprise organizations only). A channel that holds one, such as `mention_only`, rejects `null` with `400`. The API accepts `null` only where nothing is stored, meaning a workspace or a channel with no reply mode, and in those cases the request leaves the reply mode as it was.